A junior DevOps hire opens the Terraform directory of the Claude apps gateway AWS example, `examples/gateway/aws/terraform` in anthropics/claude-code, and cannot tell which file he is supposed to edit.

Five files make up the module. `versions.tf` holds the provider pins for aws and random. `variables.tf` declares all inputs, with defaults that match those of `setup.sh`, the example's scripted deployment. `main.tf` defines the resources. `outputs.tf` exposes the DNS name and zone ID of the ALB (the load balancer), the image, the roles and the DB endpoint. The last one, `terraform.tfvars.example`, is where his work starts, because it is meant to be copied and edited:

```bash
cp terraform.tfvars.example terraform.tfvars   # edit it
```

His own values go into the new `terraform.tfvars` file.